**Fine-grained configuration of an MCP extension**

When an optional addition to the Model Context Protocol (MCP) needs detailed configuration, that configuration can travel in the messages exchanged between client and server. Not every extension has to define it. The values carried this way are the extension's settings, which were allowed by SEP-2133, the "Extensions" proposal created on 2025-01-21. That proposal records the design as accepted and leaves out any protocol changes made after it was finalized.